**XPO-specific patterns for XAF business logic**

When XPO is detected as the object-relational mapper (ORM) of a DevExpress eXpressApp Framework (XAF) application, the Claude marketplace plugin Dx Xaf calls for loading an additional skill. It deals with `XPQuery`, `XPCollection`, `Session`, and `UnitOfWork`, and with business logic and CRUD patterns particular to XPO. Its parent skill is `devexpress-xaf-business-logic`, and the sub-skill itself is called `devexpress-xaf-business-logic-xpo`.